For months, a hardware design engineer has accepted one-line code suggestions in his editor. A colleague says AI tools can now take on work at the scale of a project, and he wants to see what that means for hardware design specifically.

One of the stated topics of Anthropic's webinar "Claude Code for Semiconductor Teams" is what "project-level task execution" looks like in practice for hardware design workflows. Anthropic contrasts it with line-level autocomplete, the kind of suggestion he already uses, and describes it as a step change beyond that. The webinar sets out to cover both the practice and the reason Anthropic sees it this way. Among the featured speakers is Mahima Rupakula, who works in Applied AI, Hardware Design at Anthropic. The session is available on demand at https://claude.com/resources/webinars/claude-code-for-semiconductor-teams.